**Client tools come in two kinds**

Client tools are the Claude API tools whose calls your application executes. Claude returns a `tool_use` block, your code performs the operation, and you reply with a `tool_result` block. The two kinds differ only in where the schema, the description of a tool's input, originates. With a tool you define, writing the schema is your job. With the memory, bash, text editor, computer use, and browser use tools, Anthropic publishes the schema and trains Claude on it.